A consultant building a reporting agent wants two extras: a set of packaged instructions the agent can use, and notes that it keeps for later. He searches the NVIDIA OpenShell quickstart for Claude Managed Agents (`managed-agents/self-hosted-sandboxes/openshell` in `anthropics/claude-quickstarts`) for a setting and finds none.

Nothing is missing from his copy. The demo, which runs each session's tool calls in a sandbox confined by an OpenShell policy, covers neither skills nor memory stores. It gives a direction for each. For skills, it advises baking the skill files into the sandbox image; a change to the `Dockerfile` takes effect after `./start.sh` is restarted to rebuild the image and a new session is created. For memory, it points to the sibling quickstart at `../docker-memory/`, next to the `openshell` directory.